**What an MCP prompt function returns**

An MCP prompt function, the code behind a pre-built instruction template on a Model Context Protocol server, returns a list of messages, and those messages are sent directly to Claude. The simplest list holds one user message, as in the Python line below. The list may also contain several user and assistant messages, which lets the author build more complex conversation flows.

```python
return [base.UserMessage(prompt)]
```